Sofia, a DevOps engineer at a retailer, currently starts her code-review agent with a bare `docker run agent-image`. She has been asked to lock it down and wants a complete starting point. A security-hardened container for Claude Code or a Claude Agent SDK application might look like this:

```bash
docker run \
  --cap-drop ALL \
  --security-opt no-new-privileges \
  --security-opt seccomp=/path/to/seccomp-profile.json \
  --read-only \
  --tmpfs /tmp:rw,noexec,nosuid,size=100m \
  --tmpfs /home/agent:rw,noexec,nosuid,size=500m \
  --network none \
  --memory 2g \
  --cpus 2 \
  --pids-limit 600 \
  --init \
  --user 1000:1000 \
  -v /path/to/code:/workspace:ro \
  -v /var/run/proxy.sock:/var/run/proxy.sock:ro \
  agent-image
```

The command drops Linux capabilities, restricts syscalls, makes the root filesystem immutable, cuts off external networks, limits resources and runs as a non-root user. Code is mounted read-only, which suits reviewing. The mounted Unix socket connects to a proxy running outside the container, which she must run on the host for the agent to reach other hosts. Sofia swaps in her own paths and avoids mounting directories like `~/.ssh`.